**Checking length, words, syntax and reading level**

Some questions about a model's output can be answered by a program. How long is the response? Does it include, or avoid, certain words? Is its JSON, Python or regex syntactically valid? Does a readability score show an appropriate reading level? In prompt evaluation as taught in Claude Academy's course on Claude with Google Cloud's Vertex AI, these checks are the common uses of a code grader, which is custom code able to carry out whatever programmatic test its author writes.